Turn length on Claude Fable 5 is among the biggest changes that teams meet when they adopt the model. Effort, the primary control over the trade-off between intelligence, latency, and cost, plays a part: at higher effort settings, one request on a hard task can run for many minutes. Autonomous runs can go on for hours. Three parts of an application should be adjusted ahead of the migration to Claude Fable 5: client timeouts, streaming, and the progress indicators shown to users.